# Code Review: A Streaming Step for a Claude Agent

**Context.** The author is writing an agent with the Anthropic TypeScript SDK. An agentic loop sends a request to Claude, runs any tools the reply asks for, sends back the results, and repeats. The change under review streams one turn of that loop.

```typescript
const stream = client.messages.stream({
  model: "claude-opus-5-6",
  max_tokens: 64000,
  messages,
});

let text = "";
await new Promise((resolve) => {
  stream.on("text", (delta) => {
    text += delta;
    if (delta.endsWith(".")) resolve(text);
  });
});
console.log(text);
```

**Comment 1: remove the Promise wrapper.** This one guesses at the end of the reply and has no path for an error or an abort. Wrapping `.on()` events in `new Promise()` is the wrong pattern in any form, because `finalMessage()` already deals with completion, error and abort states internally.

**Comment 2: the loop needs a message.** A string of accumulated text omits the rest of the turn, such as tool calls. `await stream.finalMessage()` returns the full `Anthropic.Message` despite the streaming. A hand-written streaming agent is built from exactly this pairing: `stream()` plus `finalMessage()` on each pass of a tool-use loop.

**Comment 3: show the text as it arrives.** Logging once at the end discards the benefit of streaming. Pass each delta to `process.stdout.write()` for immediate display.

**Comment 4: plan for interruption.** A stream that is cut off can leave incomplete content, and the user may already have seen part of it. Handle that case explicitly.

**Suggested revision:**

```typescript
stream.on("text", (delta) => process.stdout.write(delta));

try {
  const message = await stream.finalMessage();
  // Hand `message` to the tool-use loop
} catch (err) {
  console.error("\n[Reply incomplete]");
  throw err;
}
```